**Q: New to this. The user clicks "allow" on the outside provider's consent screen. What does my MCP server do next?**

Follow the non-normative third-party authorization example in the Model Context Protocol 2026-07-28 specification, in which URL mode elicitation has sent the user's browser into an OAuth flow. Once the user consents to scoped access for your server, the third-party authorization server redirects the browser to your MCP server's `redirect_uri`, and the browser loads that page.

Your server then does three things. It confirms that the `redirect_uri` belongs to it. It exchanges the authorization code with the third-party authorization server for OAuth tokens. Finally, it binds the granted tokens to the MCP user identity, so a retried `tools/call` can retrieve them.